**Rate limits and usage limits during a Claude Code goal**

Retrying right after a claude.ai usage limit, an API rate limit, or a hook that ended the turn would just hit the same failure. An interactive Claude Code session on v2.1.269 or later therefore keeps your `/goal` condition and waits instead of retrying. A session set to continue automatically at a usage-limit reset resumes the goal's work when the reset arrives. The notice reporting this state and its cause starts with `Goal paused`.